An admin may want users to approve MCP tools for a session without being able to grant a lasting "Always allow". Third-party (3P) deployments of Claude Desktop got that control on 2026-07-24: persistent approvals can be switched off while session-scoped ones keep working. The managed configuration key, introduced in version 1.24012.9, is `mcpPersistentAlwaysAllowEnabled`.